**First per-message effort change and its beta header**

A first per-message effort change may send a beta header that earlier requests in the conversation did not carry. Anthropic tested that situation on October 21, 2026, and the request read everything the previous request had cached in all 54 trials. A system message sent with no beta header read everything in all 15 trials. Conversations held 5,000 tokens on Claude Fable 5.1, Claude Opus 5.5, Claude Sonnet 5.5, and Claude Haiku 5.5, and 100,000 tokens on all but Claude Fable 5.1.